Users of a wedding-planning chat can go back and change the guest count they typed five messages ago. The app overwrites that old message and resends the whole conversation, including the reasoning blocks Claude produced earlier. On Claude Sonnet 5.6 the Claude API replies with a 400: `Invalid signature in thinking block ... bound to a different conversation`.

The cause is the edit. The history that was replayed with its thinking blocks no longer matches the conversation those blocks were bound to. This happens on every account with Claude Fable 5.2, Claude Mythos 5.2, Claude Opus 5.6 and Claude Sonnet 5.6. It also happens under preserved thinking on Claude Fable 5.1, Claude Mythos 5.1, Claude Opus 5.5, Claude Sonnet 5.5 and Claude Haiku 5.5. The lasting fix is to keep the transcript append-only instead of rewriting earlier turns.